Beekeepers ask a hobby app about mite treatments, and once in a while `claude-opus-5-5` declines a question. The developer, working in the Claude Python SDK, wants `claude-opus-4-8` to take those questions and isn't sure where each model name belongs.

Client-side fallback, a beta feature, puts them in two places. The backup models go to `BetaRefusalFallbackMiddleware` as a list of dicts, and that object goes in the `middleware` list of the `Anthropic` constructor. The first-choice model stays in the `model` argument of the beta Messages call.

```python
from anthropic import Anthropic, BetaRefusalFallbackMiddleware

client = Anthropic(
    middleware=[
        BetaRefusalFallbackMiddleware([{"model": "claude-opus-4-8"}]),
    ],
)

response = client.beta.messages.create(
    model="claude-opus-5-5",
    max_tokens=1024,
    messages=[{"role": "user", "content": "When should I treat a hive for mites?"}],
)
print("Served by", response.model)
```

Every retry is its own request, charged at the fallback model's prices.